**Installing the Anthropic C# SDK for OpenTelemetry**

The package named `Anthropic` is the Anthropic C# SDK, and OpenTelemetry setup calls for its latest version. Add it with the `dotnet` command:

```bash
dotnet add package Anthropic
```

`OpenTelemetry.Exporter.Console` is the extra package for an application that doesn't use the OpenTelemetry SDK yet. It installs that SDK with a console exporter, used to print spans (records of traced operations):

```bash
dotnet add package OpenTelemetry.Exporter.Console
```